Eval runs spend money, so the person is told what one will consume before it starts: the number of tasks times reps, a token estimate, its basis and how trustworthy it is. The figure comes from `scripts/estimate.py` and is set beside actual use once the run finishes. It stays in tokens unless the person supplies prices. It also omits what Claude itself uses while reading and editing, and Claude has to say so, since that usage cannot be measured by the skill. These are requirements of Anthropic's `single-agent-loop` skill in the single-agent-loop-kit repository.